`anthropic.BetaCompactionBlock` is the Anthropic Go SDK type for a compaction block, the content block that holds the summary produced by the Claude API's beta compaction feature (`compact-2026-01-12`). Code detects one by ranging over `resp.Content` of a response from `client.Beta.Messages.New`, calling `AsAny()` on each block, and asserting the type:

```go
for _, block := range resp.Content {
    if _, ok := block.AsAny().(anthropic.BetaCompactionBlock); ok {
        fmt.Println("compaction block")
    }
}
```